Some upstream systems keep no history that a server can point back into, so missed events can't be replayed. MCP Events, a Beta extension of the Model Context Protocol, allows for this by making replay optional per event type. A client subscribed to such a type always starts from now, and events that happen during a gap in its connection are unrecoverable. The server tells the client that an event type works this way by returning `cursor: null` in place of a stream position.